Consider an organization that has neither Enterprise Frontier Safeguards nor Enterprise Data Controls, the two offerings that include approval for Access Transparency (the audit record of Anthropic personnel access). It must request that approval from its Anthropic account representative, and receiving it still leaves the feature off. It must also turn on the Compliance API. Skipping either step means Anthropic can decline when the organization tries to attach a customer-managed encryption key (CMEK).